**Four features, four controls**

Thandiwe maintains a show-notes generator for a podcast network. It sends Claude guest headshots and PDF press kits by link, and it also uses web search, web fetch, and the MCP connector. Asked to draw up a list of where each one is controlled, she assumes a single master switch covers anything involving the internet.

The **Capabilities** page of the Claude Console (https://platform.claude.com/settings/capabilities) splits them up. **Allow images and PDFs by URL** covers images and PDFs sent with a `url` source. Web search, web fetch, and the MCP connector have separate settings on the same page, so her list needs a line for each.

The URL setting is on by default, an organization admin can turn it off, and it exists only on the Claude API, Claude Platform on AWS, and Claude Models on Google Cloud (Anthropic managed).